Error handling for a scenario that cannot happen is something a prompt can tell Claude Fable 5 to leave out, along with fallbacks and validation for such scenarios. The prompt can also ask for a direct code change in place of a feature flag or backwards-compatibility shim, whenever a direct change is possible. Internal code and framework guarantees are to be trusted. Validation remains where user input arrives and where external APIs are called, the points known as system boundaries.